`cold-start-interview` and `oc-status` are two skills in `litigation-legal`, the Litigation Counsel Plugin of Anthropic's claude-for-legal repository. The first builds the house practice profile, which persists across every matter and covers risk calibration, landscape and style. The second drafts weekly status-request emails to outside counsel (OC) across the whole portfolio, as markdown and as Gmail drafts. The Gmail drafts need an authenticated Gmail MCP server, which is not bundled with the plugin; otherwise the skill falls back to markdown files.